**Q: Our metrics show one Claude request where I'd expect two after a refusal. Is there a hook that exposes the retries that the fallback middleware sends?**

You can get this with SDK middleware of your own. Claude's client-side fallback (beta) is itself a middleware, which resends a refused request to the models on your list. Any middleware that you register after it sees every request, so the refused attempt and the retries all pass through your code.

Put your counter or logger there and record one entry per attempt. The position is the part to verify: your middleware has to be registered after the fallback one on the client. For a cross-check, the response's `model` field and `fallback` blocks show which models ran.